Claude Tag, the Claude app that works in Slack channels, isn't available in a Claude organization that has any one of three policies: Zero Data Retention (ZDR), customer-managed encryption keys, or the HIPAA configuration applied to Claude Code (local mode) and Cowork (local mode). An organization in that position can ask its account team about creating a separate Claude organization without those policies and connecting the Slack workspace to that one instead.